A regional sports league's game-recap writer stopped billing one club sometime last month. The developer has been scrolling through old logs to guess the date and who did it.

No guessing is needed with Claude Platform OAuth (beta). Fetch the club's user profile with `GET /v1/user_profiles/{id}`, and when `connection_status.type` is `disconnected`, read two more fields. `last_revoked_at` gives the time the last connection ended, and `last_revoked_reason.type` gives the cause.

Two reasons are documented. `revoked_by_admin` means that a member of the club's organization with the Admin or Billing role unlinked the app. `revoked_by_app_owner` means that the developer's own organization or back end unlinked the club. Those two are examples only, so code that branches on the reason needs a fallback for other values.